Asking another party to keep evidence ahead of an anticipated dispute means telling it to suspend auto-delete, preserve metadata and preserve devices, and warning that spoliation can bring an adverse inference, sanctions or fee-shifting. Anthropic's claude-for-legal repository places those points after a description of the dispute, the categories of documents, data, systems and communications covered, the named custodians likely to hold relevant material, and a date range. The letter ends by requesting acknowledgment, above a signature block. The outline is the preservation demand skeleton, which the litigation-legal plugin's `/demand-draft` skill applies only if no seed doc exists.